**Removing invalid thinking by hand (Claude API)**

Manual removal resolves the preserved-thinking 400 without `"drop_block"`. It applies where `prefix_mismatch_behavior` cannot be sent, where thinking is off, or after a secret, personal data or injected text has been removed, since `"drop_block"` leaves that thinking in the stored history. Strip the block the error names and every later `thinking` and `redacted_thinking` block, and keep them out. When the history contains `role: "system"` messages or two consecutive messages of the same role, strip all `thinking` and `redacted_thinking` blocks instead.